**Writing the onboarding card for new interns**

A mentor at a public-transit data lab needs a short card that takes interns from signing in to chatting with their own agent, without installing anything. The console of the lab's self-hosted Claude Managed Agents server, its built-in webpage, does this with no SDK or CLI:

1. In the sidebar, select **Agents** and click **Create agent**.
2. Select a starting point, such as **Blank agent**, and enter a name.
3. Click **Create agent**. The agent's page opens.
4. Click **Start session**, select an environment, and click **Create session**. The session's page opens.
5. Enter a message in the box at the bottom of the page and send it.

The card should name an environment that a worker is polling. A blank agent's built-in tools, such as `bash`, run on a worker, and without one the first tool call waits.